The `procedure-coding` skill in Anthropic's anthropics/healthcare repository tells Claude not to output quality-reporting G-codes (the G8-/G9- range) or non-covered-item codes. These codes report participation in a quality program or a coverage determination, so whether they belong on the claim depends on the practice's program enrollment and the payer, not on the clinical documentation. The skill adds that a data point in the note, such as BMI in vitals, a reviewed medication list or tobacco status in social history, is not by itself a reason to report the corresponding quality code.